Every new retail client of a fashion-trend report generator sends an S3 bucket name, a region and an AWS account ID, and a developer wants one short script to turn those into a registration. The Anthropic Python SDK has an Admin API method for this, under `client.beta`, for Enterprise Frontier Safeguards (EFS) on Claude Platform:

```python
client = anthropic.Anthropic()

storage = client.beta.organization.external_storage.create(
    display_name="Example Co retention",
    user_profile_id="uprof_011CZkZCu8hGbp5mYRQgUmz9",
    provider_config={
        "type": "aws",
        "account_id": "444455556666",
        "bucket_name": "exampleco-claude-retention",
        "region": "us-east-1",
    },
)

print(f"id: {storage.id}")
print(f"status: {storage.status.type}")
```

The retailer's three details go in `provider_config`. Its user profile ID goes in `user_profile_id`, which can't be added later. The result exposes the ID as `storage.id` and the status one level deeper, as `storage.status.type`. During the beta, talk to the Anthropic account team before attaching a customer's bucket.